**My friend showed me the Reflect recap in her Claude settings, but I can't find it in mine. Why would she have it and not me?**

Start with your plan. Claude's monthly recap, which appears as Reflect in Settings and summarizes how you've used Claude, is available on Free, Pro, Max and Ultra plans. It isn't available on Team or Enterprise plans. If you and your friend are on the same eligible plan, the difference may be the gradual rollout: the recap isn't on every account yet, so accounts on the same plan may not all see it. Check back later in that case. The recap also appears only when memory is on.